Up to 10 listed users, each held to a monthly limit of $50 or less: those are the bounds on who can link a freshly created OAuth app that bills customers' Claude Console organizations. Going live involves domain verification by the platform and a review by Anthropic, with an exception for platforms whose organization has invoiced billing. These restrictions describe the testing stage, where every new app in the linked billing beta starts.